Subscribers to a tabletop-game designers' tool can request long research briefs on historical settings. Its creator, Jonas, plans to route every brief to Claude Fable 5.2, reasoning that the frontier model must produce the best research.

Anthropic's measurement points the other way for one research benchmark. On the 44 DeepResearch Bench II tasks scored for every model, each at default effort on the Messages API, Fable 5.2 cost 4.3 times what Claude Sonnet 5.5 cost and showed no measurable gain in score. Against Claude Opus 5.5, it cost 2.9 times as much and scored 1.9 points lower.

What a more expensive model buys has to be measured on the workload itself. Jonas should gather a set of real brief requests, run them through all three models, grade the results, and compare cost per completed brief. Fable 5.2 has data retention requirements to check before that trial.